Exports have to happen while content still exists, because Anthropic's Compliance API cannot bring back what has been removed. One route to removal is expiry, where content passes the window the organization has set. Another is a permanent deletion issued through the API itself, after which there is no recovery window. The first is removal by the organization's retention policy, and the second is a Compliance API hard delete.